Self-hosted environments in Claude Managed Agents (beta) give `user.interrupt` an additional role. If a worker claims a session's work item and fails it, with a memory-store mount error for instance, the session sits `idle`. Sending the interrupt puts the work back in the queue, and the next worker claim retries it. In Python:

```python
client.beta.sessions.events.send(
    session.id,
    events=[{"type": "user.interrupt"}],
)
```

This is an exception to the usual rule, under which interrupting a thread idle with `end_turn` or `budget_reached` does nothing.